**Claude Fable 5.1 thinking minted after an outside turn**

Claude Fable 5.1 can produce `thinking` blocks in a conversation that already holds a turn from a non-Claude model, and those later blocks stay valid when replayed under preserved thinking. The guarantee depends on how the outside turn was added. It must have been appended after the existing history as an ordinary assistant message (`text` and `tool_use` content, without `thinking` blocks), with no change to anything earlier in the conversation.